**`mcp-publisher login github`**

`mcp-publisher login github` authenticates you with the Model Context Protocol (MCP) Registry, which is in preview, using a GitHub account.

```bash
mcp-publisher login github
```

The terminal prints instructions and waits:

```text
Logging in with github...

To authenticate, please:
1. Go to: https://github.com/login/device
2. Enter code: ABCD-1234
3. Authorize this application
Waiting for authorization...
```

`ABCD-1234` is an example, so enter the code shown in your own terminal. After you authorize the application, the terminal shows "Successfully authenticated!" and "✓ Successfully logged in".